**Timeline of a Bid Under the grant-rfp-writer Skill**

The gotchas file of grant-rfp-writer, a skill in Anthropic's small-business plugin, attaches several tasks to particular points in a grant or contract bid. In order, they run as follows.

**Before deciding to bid.** Portal status is checked as part of the go/no-go, the decision on whether to respond. Registration with SAM.gov and several agency systems takes days to weeks, and the file calls a finished, winning proposal that cannot be uploaded the most avoidable loss in this work. Its bad example drafts for three weeks and starts registering two days out. If registration will not be done in time, the outcome is a no-bid and a note to register now for the next cycle.

**Before writing any prose.** Claude is told to build the compliance matrix, which lists every requirement, maps it to a section and gives it a status. A missing required form scores zero no matter how good the narrative is, and evaluators are usually required to reject rather than allowed to overlook.

**While scheduling.** Signature routing is counted backwards from the deadline like any other task. The cautionary case is a team that writes a strong technical approach and learns on submission day that form SF-33 needs a wet (handwritten) signature while the director is out of town.

**While allocating pages.** The solicitation's evaluation section is a published scoring rubric, so effort goes to the sections that carry the most points. The file's sample breakdown reads:

```
Scoring: technical 40, past performance 30, key personnel 20, price 10.
```

A writer who favors the interesting section over the valuable one loses by a margin that reallocating the effort would have covered.